# Worked example: ranking debtors and totalling receivables in QuickBooks

Suppose an owner asks Anthropic's Small Business plugin, "Who owes me money, and how much in all?" The plugin's QuickBooks report traps file (`small-business/shared/quickbooks-report-traps.md`) treats this as two questions, and its Trap 1 explains why.

An aging report sorts unpaid balances into buckets by age. According to the file, QuickBooks aging reports must be constrained, for instance with `top_n`, or they overflow the output limit. The `summary` block on a constrained call, however, is computed over only the rows that came back. It carries no partial label, and the response gives no sign of truncation.

The file reports a measurement taken on the same ledger on the same day:

| Call | `summary.totalReceivables` | Customers | 91+ bucket |
|---|---|---|---|
| `top_n = 10` | USD 25,907.38 | 10 | USD 0 |
| no `top_n` | USD 37,054.65 | 20 | USD 467.00 |

The top-10 call came in 30% low and showed the 91+ day bucket as empty, so the one genuinely bad debt on the book vanished without warning.

A skill following the file therefore makes two calls:

1. **A constrained call** supplies the names and the ranking. It answers "who are the biggest offenders," never "what is the total."
2. **A separate call** supplies the total, read from the balance-sheet accounts receivable (A/R) line, or the accounts payable (A/P) line when the question concerns bills owed. That line is always the whole book and always small.

In writing the answer, the skill never quotes `summary.totalReceivables` or `summary.totalPayables` from the constrained call. Should the constrained call be the only one available, the skill labels the figure "top N only" in its output and says so out loud.